Catching gaps in a regulatory package before it ships is one task Anthropic describes for life science teams: clinical and preclinical data are compiled into structured submissions and automatically cross-referenced against FDA guidance. Drafting a clinical trial protocol is another. That work involves researching FDA guidances and analyzing comparable trials on ClinicalTrials.gov, and it ends in a structured draft for biostatisticians and regulatory affairs to review. Anthropic says both tasks are carried out by Claude.